A landscaping contractor named Devon has a site with years of project posts and photo galleries. Before starting setup with Anthropic's Small Business plugin, he asks how much of it Claude is going to read.

Only a few pages. The website-research reference of smb-onboard, the plugin's onboarding skill, tells Claude to fetch the homepage plus whichever of these pages exist and are linked from it: about, services or products, pricing, locations and contact. Three or four pages in total is enough, and the reference says that this is not a full site crawl. If Devon's homepage links to a services page and a contact page but he has no pricing page, those three pages cover the step. The short list fits the purpose of the research, which is to replace interview questions while onboarding still finishes in 15–20 minutes.